Months of degraded customer email can trace back to one outreach batch. When mail goes in volume to pattern-guessed addresses, the resulting bounces get the sender's domain flagged, and the harm reaches the business's ordinary correspondence with real customers. The owner cannot foresee it, and nobody links the problem to the batch that caused it. Anthropic's outreach-composer skill, in the Small Business plugin, ranks this as the most damaging of the failures in its gotchas reference file.